**Q: I'm new to Claude Code. I keep several git repos in one parent folder and start my session there, and sometimes I pull in one more repo with `/add-dir`. Can `/diff` show me changes across all of that?**

Both setups were covered by Claude Code 2.1.352 (December 17, 2026). That release added tabs to the `/diff` command for your session's repositories, such as a repository that you added with `/add-dir`.

The same release added `/diff` support for sessions started in a folder that holds several repositories, which matches your parent-folder layout. To see the tabs, run:

```
/diff
```

If they don't appear, check your installed version with `claude --version`; the feature arrived in 2.1.352.